A production scheduler looks over a customer's package of three parts and suspects an error. The brackets are wanted in one month and the housings in another, the quantities do not match, and only one part calls for a certification. According to the customer-inquiry-intake skill in Anthropic's Claude for Manufacturing plugin, nothing here is unusual.

The skill says that different parts in one request for quotation (RFQ) can carry different delivery dates, different quantities and different certifications, and that this is normal. Its contract holds dates per line for exactly this reason, so each line item keeps its own date. The variation is no ground for breaking up the package. A multi-attachment RFQ remains one inquiry with several line items, which preserves the fact that the customer asked for the parts together.